The word "null" keeps appearing in the reply files that Aiko's homemade test script collects. It shows up after turns in which Claude only used tools and wrote no text.

The `e2e-stop-hook-capture.sh` Stop hook script for testing Claude Code self-hosted environments (public beta on Team and Enterprise plans) handles that case. The `last_assistant_message` field in the hook's stdin JSON is absent when the final assistant turn had no text, such as a tool-use-only turn. The script ends like this, with `sid` holding the session ID:

```sh
jq -r '.last_assistant_message // empty' >> "$E2E_REPLY_DIR/$sid.txt" 2>/dev/null
exit 0
```

The `// empty` filter turns the missing field into a zero-byte write rather than the literal string "null". The script always exits 0, so it never fails the turn. Aiko needs `jq` on the test runner, because the script requires it.